A C# project that targets .NET Standard 2.0 and needs to call the Claude API depends on a change made on 2025-11-25, when the Anthropic C# SDK added support for that target. The version number to remember is 10.4.0. It was the last 10.x release before 11.0.0 (2025-12-01), which switched properties to readonly types as a breaking change.